Before creating a Workload Identity Federation rule on Claude Platform, decide whether it serves every workspace or a named one. Every workspace in the organization is covered by setting the boolean `applies_to_all_workspaces` to `true`. Otherwise you must name a workspace from the same organization that has the target service account as a member, and minted tokens fall under its quota, billing and rate limits. Its `wrkspc_...` ID goes in the rule's `workspace_id`.